**"Reframe the Question"**

"Reframe the Question" is Strategy 3 in the risk assessment skill of Anthropic's Bio-Research plugin. It adjusts a project's scope so that fewer critical assumptions are needed while the impact is maintained. In the skill's example, the original goal is to identify new enteroendocrine cell types, which is high risk because they may not exist. The reframed goal is to better characterize known but incompletely understood cell types, which carries lower risk.